# How to Deliver a Briefing With the report-pack Skill

These steps describe how Claude hands over results in report-pack, the recurring-report skill in Anthropic's Small Business plugin, once `report-builder` has produced the pack and `business-pulse` has produced its context snapshot (the pulse).

**1. Compose one message.** Put the pack summary first, the pulse second in two or three lines, and the workbook last. Never send the pack and the pulse as separate deliverables. Apart they are two things to read, and together they are one briefing.

**2. Add the HTML artifact.** Render the briefing as a single artifact in the house style found at `../../shared/artifact-style.md`. The chat summary and workbook still go out, because the artifact is an addition and never a replacement. Lay it out as follows:

- Headline metrics appear as stat tiles, with comparisons as context lines.
- Grouped report rows go in a table with tabular-nums.
- The pulse sits in its own panel below, with a warn or critical status pill on watch-list items.
- Down sources are named in one quiet footer line.

**3. Ship with gaps.** When a source is down, `report-builder` marks that metric "n/a" and names the source. Incomplete data is never grounds for skipping a scheduled delivery, since a silent Monday makes the plugin look broken and the owner stops expecting the pack.

**4. Close, on interactive runs only.** Give one line on what was delivered, then the most relevant next step and at most two others. Offer "cash forecast" (`cash-flow-snapshot`) if the pack raised a cash question, "who owes me money" (`invoice-chase`) if the pulse flagged overdue accounts receivable, and "build me a report" (`report-builder`) to change what the pack tracks. Three offers is the maximum, and an offer the owner declined this session is not repeated. Scheduled runs omit this close.